"It's only one line of dialogue, so can't we use the simpler model?" asks a social media intern who needs a six-second clip of a person greeting followers. He is working with Claude and the QuickDesign skill, part of the quickdesign plugin in the anthropics/claude-plugins-community repository, and he has noticed two similar slugs: `seedance-2.0-r2v` (Seedance 2.0 Reference-to-Video) and `seedance-2.0-i2v`. The skill tells Claude not to downgrade to `seedance-2.0-i2v` because a script seems "short enough". Its reasoning is that Seedance 2.0 R2V handles a single shot of 4 to 15 seconds just as well as it handles multi-segment work, and the skill says R2V has "strictly more capability". A short script is therefore no reason to switch, and the intern's six-second greeting stays on `seedance-2.0-r2v`.